**Turning a brainstorm into a Zoom whiteboard**

Problems, ideas and next steps from a brainstorm can become a Zoom whiteboard through one tool on the Zoom Whiteboard MCP server. Before calling it, a developer should validate its request schema, the input format it expects, as the guide in the partner-built Zoom plugin for Claude (in Anthropic's knowledge-work-plugins repository) advises. The tool that takes these brainstorm inputs is named `create_a_whiteboard_for_brainstorming`.